**Logs vs. Usage in the Claude Console on Claude Platform on AWS: what's in each?**

**Logs** is the per-request view, and it requires the Admin role. Each entry carries metadata such as the time, model, workspace, token counts, and status. The text of prompts and responses is not part of a log entry, so you can see how a call ended but not what was said.

**Usage** reports token usage by model, workspace, and dimension. It isn't instant: data for a request can take a few minutes to show up, so a missing number right after a call doesn't mean the call went uncounted.